**Advisor output visibility in Claude Managed Agents**

An advisor in Claude Managed Agents (beta, header `managed-agents-2026-04-01`) is a second, more capable model that an agent's working model can consult in the middle of a turn. It is declared in the agent's `multiagent` roster as `{"type": "advisor", "model": ...}`. Whether the developer gets to read what the advisor said is a property of that advisor model. Anthropic sets it through the same policy that governs the advisor tool in the Messages API, so the model named in the entry determines if consultations arrive as readable text.